The Messages API is the primary surface that Anthropic offers for building applications with Claude. Seven kinds of work fit it: single requests, streaming chat, tool use, batch processing, prompt caching, structured outputs, and custom agent loops. It is one of two surfaces documented by the open-source `claude-api` Agent Skill, the other being Claude Managed Agents (beta).